A load check counts hours by work centre, so each operation of a job has to be assigned to one. The routing supplies that assignment, and for a geometry-derived operation the machine class to work centre map in the Plant context supplies it. Both lookups are specified in `date-and-load.md`, the delivery-date reference of the `quote-build` skill in Anthropic's Claude for Manufacturing plugin.